**256 KiB per file, 512 files per plugin**

A plugin headed for the Claude plugin directory should contain no more than 512 files, and each one should be smaller than 256 KiB. Images and fonts are exempt from that 256 KiB figure. Going over either number in the plugin folder (the folder containing `.claude-plugin/plugin.json`) causes the version to be held for a reviewer, and the developer portal's report labels the problem **Files or downloads the validator couldn’t inspect**.